**What happens to each side, old and new, when the IDs in `slack` change on a Claude Tag channel resource?**

Terraform replaces the `anthropic_beta_claude_tag_slack_channel` resource. The old channel is removed from Claude Tag, including its sessions and memory, and you can't undo that.

If the new channel is already set up, the apply acts like any first apply and clears whichever of `enabled`, `instructions`, `model`, `environment_id` and `guest_policy` you left out. Those stored values can't be recovered, and the plan doesn't list them. While `deletion_protection` is `true`, the plan for this change fails. All of this runs on the beta Claude Tag API, which is available to Claude Enterprise organizations only.